Events that a Claude Managed Agents session emits before its stream opens are not delivered on that stream. A Java client that posts its user message first can therefore miss whatever happens before it subscribes. The stream-first order in the Anthropic Java SDK avoids the gap: call `streamStreaming` in the try-with-resources header, then submit a `BetaManagedAgentsUserMessageEventParams` wrapped in `EventSendParams` with `events().send` in the body. Both methods belong to `client.beta().sessions().events()`.

```java
try (var stream = client.beta().sessions().events().streamStreaming(session.id())) {
    // the stream is open, so the message goes out now
    client.beta().sessions().events().send(session.id(), EventSendParams.builder()
        .addEvent(BetaManagedAgentsUserMessageEventParams.builder()
            .addTextContent("Review the auth module")
            .build())
        .build());
}
```